Asking for drafts, reporting on quiet days and keeping track of what's done are three of five habits that Anthropic ties to writing a good scheduled task for Claude. The aim of all five is a task that runs well when the user is not there. Attendees learn them in "Scheduled tasks: hand Claude the work you repeat every week", a live session that Anthropic and partner Andela planned for Dec 22, 2026.